While setting up a language tutoring chatbot, a solo developer hunts for the step where she picks how much traffic her new organization may send to Claude. She also worries that whatever allowance she starts with will be permanent, even after her student numbers grow.

She has nothing to pick at the start. An organization using the Claude API is placed on a usage tier automatically. A usage tier is a level that carries a spend limit (maximum monthly cost) and rate limits (maximum requests and tokens per minute). The starting placement is also not fixed, since an organization can move to a higher tier over time.

To see what her current tier allows, she opens `https://platform.claude.com/spending/rate-limits` in the Claude Console. If she needs more, the Claude documentation explains the process under "Requesting higher limits."